**Answering a subagent's tool call from the primary stream**

A subagent's custom tool call or MCP tool permission request can surface on the primary thread's stream in a Claude Managed Agents (beta) session. Replying needs no thread identifier: `custom_tool_use_id` is enough to route a `user.custom_tool_result`, and `tool_use_id` is enough to route a `user.tool_confirmation`. The cross-posted `agent.custom_tool_use` or `agent.mcp_tool_use` event is recognizable by a value in `session_thread_id`, which stays empty on a thread's own events. Clients read that field for information and never echo it in the reply.